`contract_version` is an integer carried by each handoff contract in the Claude for Manufacturing plugin, found in anthropics/claude-plugins-official. It increments when the shape of the contract changes and stays the same when only values change. A consuming skill that reads an older version takes the fields it knows and treats the rest as absent. It then follows the missing behavior declared for each absent field, which is Required, Degrades or Optional.